# Questions and answers on configuring self-hosted workers

These answers concern the `ant` CLI worker for self-hosted environments in Claude Managed Agents, a beta feature.

**What does my script get when I use `--on-work`?**
The flag makes `ant beta:worker poll` invoke your script for each work item it claims, in place of running tools in process. Read the work item as JSON from standard input, and read session details from environment variables.

**Which variables do I set, and which does the poller set?**
You set `ANTHROPIC_ENVIRONMENT_ID` and `ANTHROPIC_ENVIRONMENT_KEY` on the worker host, and the poller passes both along to the script. The poller itself sets `ANTHROPIC_WORK_ID` for the claimed item and `ANTHROPIC_SESSION_ID` for the session that item represents.

**Can the worker talk to a different API endpoint?**
Yes. Set the optional `ANTHROPIC_BASE_URL` on the worker host to override the default.

**Where does the webhook signing key go?**
Put `ANTHROPIC_WEBHOOK_SIGNING_KEY` on the host that handles webhooks, where it verifies the payloads that arrive.

**How do I get machine-readable logs?**
Change `--log-format` from its `text` default to `json`, the format intended for structured log ingestion:

```bash
ant beta:worker poll --on-work ./handle-work.sh --log-format json
```

**Do transcripts disappear when my worker exits?**
No. Sessions are stateful resources whose transcripts persist until you delete them. Managed Agents does not qualify for zero data retention (ZDR), apart from self-hosted Managed Agents under Legacy ZDR.